**If I hash a memory's text on my own machine, I figure it won't match `content_sha256`, since the server probably normalizes the text first. True?**

No, the server applies no normalization. In the `anthropic_beta_memory` data source of the Anthropic Terraform provider, `content_sha256` is the SHA-256 digest of the UTF-8 bytes of the memory's `content`, written as lowercase hex and 64 characters long. A client that hashes the same bytes locally computes the same value.

A locally computed hash has two uses. One is a staleness check, where you compare your hash with the attribute to see whether your copy still matches the memory. The other is as the value for a `content_sha256` precondition on update. The attribute is always populated, regardless of `view`.